Suppose an async tool call in the Claude Messages API has its first `status: "running"` result in `messages`, followed by a second result with no response from Claude in between. A final second result can stand by itself, so it takes the place of both. A second result that is also running has to be taken out, and its output goes in after Claude next responds. These two edits clear the 400 error `each tool_use must have a single result` for that case.